**Keeping Claude Code users on Opus 5 and Sonnet 5 only**

An administrator wants Claude Code users to select Opus 5 or Sonnet 5 and to be kept off later releases of both. Listing the two IDs alone falls short, since default prefix matching would let `"claude-opus-5"` admit Opus 5.5. The fix, on v2.1.283 or newer, is to add `availableModelsMatch` with the value `"exact"` beside the `availableModels` list in `managed-settings.json`, as the match key counts only in managed settings:

```json
{
  "availableModels": ["claude-opus-5", "claude-sonnet-5"],
  "availableModelsMatch": "exact"
}
```